"We're on AWS" is all the handover note says about a sports-statistics agent that should recall each broadcaster's preferred stat formats. The developer inheriting it needs more detail before adding recall, because two separate platforms match that description.

The recall comes from memory stores, the beta feature of Claude Managed Agents that keeps information across sessions. Amazon Bedrock and Claude Platform on AWS have different rules for them.

On Amazon Bedrock, memory store requests use the `managed-agents-2026-04-01` beta header, not `agent-memory-2026-07-22`. The agent reaches a store through memory tools that the service runs, not through a directory mounted in the sandbox, and setup follows AWS's documentation.

On Claude Platform on AWS, memory store calls use `agent-memory-2026-07-22`, and sending `managed-agents-2026-04-01` alongside it returns a 400 error. Sessions on self-hosted environments can't attach memory stores there.